**Path-scoped rules and nested CLAUDE.md files under compaction**

Rules with `paths:` frontmatter, along with a subdirectory's CLAUDE.md and `.claude/rules/` files, load into the Claude Code conversation history on demand. Because they are part of that history, compaction, which summarizes the conversation to fit the context window, can summarize them away with everything else. Afterward, Claude Code reloads them only on demand, unlike the project-root CLAUDE.md, which is reloaded from disk.